Finding and analyzing a document stored somewhere across several sites and libraries, going back over an email thread or other communications, and pulling insights out of calendar entries and chat data are all jobs a user can do inside Claude. The marketplace plugin that makes them possible is called Microsoft 365.